Neither you nor Anthropic carries security alone once a Claude Managed Agents session executes its tools on your hosts. In that beta setup, known as a self-hosted sandbox, Claude runs on Anthropic's side and requests tool calls, and a worker process that you operate performs each call locally and posts the result back. The security model for these environments is named a shared responsibility model.